A risk engineer named Sofia already pulls chains of linked transfers from MongoDB, but handing her agent a long raw list makes it hard to see whether the money forms a ring. She wants a handful of clear signals instead.

The Python function `summarize_ring` in the Claude Cookbook's MongoDB Atlas recipe for Claude Managed Agents condenses a `$graphLookup` result. Called as `summarize_ring(graph_doc, seed_account=account_id)`, it reads the `chain` array and returns five values. `circular_flow` is true when any recipient is the seed account, meaning money came back to where it started. `layering` is true when 5 or more transfers are under 1000. `network_size` counts the transfers in the chain, and `unique_accounts` counts distinct accounts. The final flag combines them:

```python
"suspicious_patterns": circular_flow or layering or network_size >= 3
```

Sofia can return this dictionary from a custom tool, and her Managed Agent reasons over it.